**MCP tunnels answer a network question**

MCP tunnels in Claude Managed Agents (beta) control how Anthropic reaches MCP servers that run in your network. They have no bearing on where the agent's code runs, which is what self-hosted sandboxes control, and the two features work independently. As a result, a session running in Anthropic's cloud sandboxes can call a private MCP server through a tunnel. That server might front a database or an internal API behind your firewall.